An IT support technician, Olga, is helping a designer set up Claude Code on a laptop. The designer wants to use a Claude subscription, but setup pauses with a question about how to authenticate, and a notice about possible charges appears after login. The designer thinks something broke.

Both messages are Claude Code's authentication conflict warnings. They appear when a subscription and an API key in the `ANTHROPIC_API_KEY` environment variable compete. The first comes during initial setup: if Claude Code detects a key among the environment variables, it asks the user to confirm which authentication method to use. The second comes after a successful login: when both credentials are active, a notification warns that unexpected API charges are possible. Since Claude Code prioritizes an environment key over a subscription, Olga should unset the variable for subscription use and verify the result with `/status`.